A research librarian wants Claude Desktop to consult the master catalog folder without editing it, and has been making throwaway copies for that purpose.

On the Enterprise plan, an owner can allow workspace folders in Organization settings > Capabilities (beta, Claude Desktop 4.29.0 or later). The owner chooses "Allow only the folders on the list," or turns it off to allow none. Marking the catalog folder "Read only" stops Claude's file tools from changing files there.

That mark covers Claude's file tools only. In the Code tab, commands, MCP servers and hooks can still change those folders and reach others. "Read only" is ignored on folders holding Claude Desktop's own data, such as a home folder, and doesn't apply over SSH to Windows. Missing folders aren't created, WSL and localhost SSH are blocked when folders are limited, and a matching policy on the computer wins.